**Gateway model metadata that doesn't take effect**

An administrator may mark tiers, labels or 1M-token context support in an LLM gateway's model list and see no change in Claude Desktop on third-party (3P). One cause is a configuration in which all `inferenceModels` entries are full model IDs: the app then doesn't call `/v1/models`, unless `modelDiscoveryEnabled` is `true`, so it never reads response fields such as `anthropic_family_tier`, `display_name` or `supports_1m`. The remedy is to use the fields on the `inferenceModels` entries themselves, for example `anthropicFamilyTier` and `supports1m`.